A mid-conversation system message in the Claude API is an entry with `role: "system"` appended to the `messages` array. It delivers operator instructions that arrive after a conversation has started, such as mode switches or injected state. Because the top-level `system` stays unedited, the cached prompt prefix is preserved, and the message carries operator authority. Only models that support the feature accept it.

```typescript
const messages = [
  { role: "user", content: "How do I read a JSON file?" },
  { role: "system", content: "Terse mode enabled - keep responses under 40 words." },
];
```